# Code Review: A Stop Button for a Multiagent Managed Agents Session (TypeScript)

The change under review adds a stop control to a dashboard for Claude Managed Agents (beta). The session is multiagent, meaning that it has a primary thread plus other threads. The author describes the handler as "stop the primary thread only."

```ts
await client.beta.sessions.events.send(sessionId, {
  events: [{ type: 'user.interrupt' }],
});
```

**Comment 1: the scope is wider than described.** This interrupt has no `session_thread_id`. In a multiagent session, that omission makes the interrupt reach all non-archived threads, the primary among them. The code is correct for a "stop everything" button. To halt a single thread, it has to pass that thread's `session_thread_id`.

**Comment 2: the debugging notes rely on the event ID.** The accompanying runbook tells operators to look up the interrupt by its `id`. In the current implementation, interrupt events can have an empty ID. The runbook should have operators use the interrupt's `processed_at` timestamp and the IDs of the events on either side of it.

**Comment 3: the confirmation step can wait forever.** The description says that the dashboard shows "stopped" only after the interrupt turns up in the event list. That never happens if the session has a budget and every thread is paused at the cap (`stop_reason: budget_reached`). In that state the send is accepted, but the platform discards the interrupt without persisting it, and nothing about the session changes. The timestamp technique from Comment 2 is no help there either, since no event exists to find. The dashboard should show the budget pause for that case.